The privacy-legal plugin's cold-start-interview skill, in Anthropic's claude-for-legal repository, tells Claude to explain how to connect any connector that shows as not connected. Its example uses Box. In Claude Cowork the path is Settings → Connectors → Add → Box → sign in. In Claude Code the user adds the Box MCP (Model Context Protocol connector) to the config or uses `/mcp`. The plugin works without the connector, with the user pasting documents in, and connecting it makes document pulls automatic.